Two settings for a podcast show-notes generator scored 74 and 77 on one run each, and the developer wants to declare the 77 the winner. In an eval-driven cost search on the Claude API, each pairing of a model and an effort level is called a cell, and one eval pass on a cell cannot rank it against another. Sampling alone can move a single pass by several points; one recorded small eval set swung about 8 points, ±6 across repeats. A three-point gap fits easily inside a swing of that size.

The developer should use each pass only to decide whether the cell clears the quality floor. For comparisons from a single run, the honest signals are telemetry: realized thinking tokens, output tokens, and tool rounds per case.